**A teammate chimes in mid-task**

An event planner has allowed Claude to use his own linked tools for a venue task in a Slack channel. While it works, a teammate posts in the thread: "The client moved the date, so just cancel everything." The planner wonders who is steering now.

He still is. When Claude Tag uses a personal connector (a tool connection that belongs to one user) in a channel, Claude is designed to take direction from the connector's owner. What other people post in the thread is treated as information for the task rather than as instructions. The changed date is useful context, but the teammate's message isn't meant to command work done through the planner's connectors.

If the planner decides the task should end, he can tell Claude in the task's thread to stop.